`Authorization` removal is how a single request goes out without the API key in Anthropic's SDKs for Claude API version `2026-10-21`. Deleting `X-Api-Key` no longer has that effect. An authentication token disappears along with the header. PHP code that did this for the whole client removes the header in a middleware.

```text
Python: extra_headers={"Authorization": omit}
Go:     option.WithHeaderDel("Authorization")
PHP:    'extraHeaders' => ['Authorization' => null]
Ruby:   extra_headers: {"authorization" => nil}
```